**`children_FiatValue_Between` in TRES: array of two floats?**

A string, not an array. As the tres-invoice-bill-matching skill in the TRES Finance plugin for Claude Code documents it, this `transaction` filter takes two comma-separated numbers inside one string. For a $0.50 bill, a ±20% window around `origAmount` looks like this:

```graphql
children_FiatValue_Between: "0.4,0.6"
```

The skill uses it when searching the TRES ledger for the payment behind an invoice or bill. A related filter, `children_Amount_Between`, is added only when the fiat price can't be trusted, such as with pre-priced historical assets.